**How do I pull our review cases from the Claude API with plain curl?**

Send a GET request to `https://api.anthropic.com/v1/compliance/review/cases`. This is List Review Cases, part of the beta compliance API. It needs no request body, and this call uses two headers:

```bash
curl https://api.anthropic.com/v1/compliance/review/cases \
    -H 'anthropic-version: 2026-10-21' \
    -H "Authorization: Bearer $ANTHROPIC_API_KEY"
```

For the key, use an Admin API key with the `read:compliance_review_cases` scope, which can call this endpoint. A review case is a record Anthropic sends about flagged messages. With no query parameters you get the open and closed cases of every organization the key can reach, newest first, 20 per page.